# Questions and answers for authors of MCP resource servers

These answers apply to the 2026-07-28 version of the Model Context Protocol (MCP).

**What counts as a resource?**
Data that gives a language model context, such as a file, a database schema or application-specific information. Servers expose it to clients in a standardized way, and each resource has a URI (RFC 3986) as its unique identifier.

**May two callers receive different resource lists?**
Yes, when the authorization presented on their requests differs. A server MAY, for example, return from `resources/list` only what the caller's granted scopes permit. Credentials arrive as input with each request and are not state of the connection, which is why this variation is allowed while per-connection variation is not.

**How do `listChanged` and `subscribe` differ?**
Both are optional features of the `resources` capability. The first concerns the collection: it says whether the server will notify clients when the list of available resources changes. The second concerns individual resources: it says whether the server supports update notifications for those requested through `subscriptions/listen` with the `resourceSubscriptions` filter.

**What does a finished read look like?**
An example result of `resources/read` is:

```json
{
  "resultType": "complete",
  "contents": [
    {
      "uri": "file:///project/src/main.rs",
      "mimeType": "text/x-rust",
      "text": "fn main() {\n    println!(\"Hello world!\");\n}"
    }
  ],
  "ttlMs": 60000,
  "cacheScope": "private"
}
```

The item in `contents` carries `uri`, `mimeType` and `text`, and `ttlMs` and `cacheScope` serve caching.

**What if the server needs more input before it can read?**
It MAY reply with an `InputRequiredResult`, under the multi round-trip requests mechanism. Expect the client to retry with `inputResponses` in the request parameters, along with `requestState` if the server provided that value.